Professor Alvarez supervises a law school clinic. She wants a plugin for her own role, one to recommend to students, and something for the operations manager, who likes to hunt for new tools.

The QUICKSTART.md of Claude for Legal, Anthropic's plugin collection in the repository anthropics/claude-for-legal, covers all three. Law school clinic supervisors install `legal-clinic` and start with `/legal-clinic:cold-start-interview`. Law students install `law-student` and start with `/law-student:cold-start-interview`. For both, the listed first command is the setup interview, through which a plugin learns the user's playbook. Legal ops staff, and anyone looking for skills, install `legal-builder-hub` and start with `/legal-builder-hub:registry-browser`.

In Claude Code, the professor installs hers with this command and then restarts:

```
/plugin install legal-clinic@claude-for-legal
```